An administrator at an engineering firm is asked by her manager which of the organization's chat projects saw activity on a particular day. She wants the answer broken down project by project, and she wants to pull it with a script.

The Claude API's beta organization analytics reference covers this under its "Apps" heading, with an endpoint named Get Chat Project Usage:

```
GET /v1/organizations/analytics/apps/chat/projects
```

It fits her question because it returns per-project activity for a given day. The method is GET, and the path runs from `/v1/organizations/analytics` through `apps` and `chat` to `projects`.

The endpoint uses cursor-based pagination, meaning results come in pages and a cursor marks where the next page begins. Her script therefore has to follow the cursor from page to page to collect the full list for that day. She should also note that the endpoint belongs to the beta part of the API.